`OfDisabled`, the variant of `anthropic.ThinkingConfigParamUnion` that turns thinking off in the Anthropic Go SDK, is rejected by Claude Opus 5.6, Claude Sonnet 5.6 and Claude Opus 5.5. The Claude API answers with a 400 at every effort level. The budget helper `ThinkingConfigParamOfEnabled` gets a 400 on these models too. Their thinking depth is controlled through `Effort` under `OutputConfig`, and a lower `Effort` is what to use in place of disabling.

```go
// Returns a 400 on Claude Opus 5.6, Claude Sonnet 5.6 and Claude Opus 5.5
Thinking: anthropic.ThinkingConfigParamUnion{OfDisabled: &anthropic.ThinkingConfigDisabledParam{}},
```